A vineyard's irrigation agent can ask the farm's own Ruby code to open a valve. The first version of that code opens the valve as soon as a request arrives, including requests that should have waited for the manager.

In Claude Managed Agents (the `client.beta` namespace of the Ruby SDK), such a function is a custom tool: the session requests it with an `agent.custom_tool_use` event, and the application executes it. The event carries `evaluated_permission`, which must be read before any work starts.

- `ask`: the call needs a confirmation first, and the tool runs only afterwards.
- `deny`: the tool is not executed, and no reply is sent for that call.

```ruby
in :"agent.custom_tool_use"
  next if event.evaluated_permission == :deny # never run, never answer
  # on :ask, confirm before running the tool
```

Output from a permitted call goes back as a `user.custom_tool_result` event.